**Write to a temporary file, then swap**

Several subagents can finish at nearly the same moment, and each result has to reach one shared JSON file. Anthropic's Python orchestration mode example for the Claude API lets a single thread update it at a time by holding a lock created with `_journal_lock = threading.Lock()`. While holding it, the thread reloads the saved entries, adds its own, dumps everything to `f"{JOURNAL_PATH}.tmp"` and calls `os.replace(temp, JOURNAL_PATH)`, a swap that is atomic on both POSIX and Windows. The helper that performs these steps is `journaled(prompt, compute)`.